# Code review: adopting sessions that another service created

This pull request lets our Python tool service handle Claude Managed Agents sessions (beta, header `managed-agents-2026-04-01`) that a different service starts. Some of those sessions use async tools, which let the agent continue while its tool calls run. `run_tool` is our own helper.

```python
def check_mode(session):
    if session.async_tools.type != "enabled":
        raise ValueError("unexpected async_tools type")

def on_idle(listed_call_ids):
    for call_id in listed_call_ids:
        run_tool(call_id)

def result_of(events, call_index):
    return events[call_index + 1]
```

**`check_mode`: right field, wrong reaction.** Reading `async_tools` on the session response is how code that didn't create a session selects the way it answers calls. The check should pick a handler instead of raising. A `type` that we don't recognize, or an extra field in the object, must not crash the service.

**`on_idle`: wrong trigger.** With async tools the session stays `running` while other work continues, so an idle event for a call might never come. A webhook is no safer. Keep an event stream open and start each tool from the call's own event, or list the events of `running` sessions as well. This function also has a duplication bug: several idle events can list the same call, and the loop would run it each time. Record started call IDs and run each call once.

**`result_of`: position means nothing.** Other events can land between a call and its result, so the next event may be unrelated. Look the result up by the call's ID. One slot per ID is enough, because a call has at most one result event on the stream of the thread that made it.

Requesting changes on all three functions.